**`tools`, `.addTool(...)` and positional tool lists**

The `tools` parameter is how the Python, TypeScript, PHP and Ruby SDKs give tools to Anthropic's beta tool runner. The remaining three SDKs place them elsewhere:

- Java chains `.addTool(...)` on the `MessageCreateParams` builder, once per tool.
- C#'s `ToolRunner` receives the list as argument two, following `MessageCreateParams`.
- Go's `NewToolRunner` receives a `[]anthropic.BetaTool` as argument one, ahead of `BetaToolRunnerParams`.

```python
client = anthropic.Anthropic()
runner = client.beta.messages.tool_runner(
    model="claude-opus-5-6",
    max_tokens=1024,
    tools=[get_weather, calculate_sum],  # defined with @beta_tool
    messages=[{"role": "user", "content": "What's 15 + 27?"}],
)
```